Sensor data, room tags, workspaces released by timeout, calendar services, calendar resources and the background image library each have Zoom Rooms APIs for reading them. None of those APIs appears under `room:master`, the classic OAuth scope for viewing and managing sub accounts' Zoom Rooms. They are listed instead under `room:read:admin` ("View all users' Zoom Rooms information"), as the oauth skill of the Zoom plugin for Claude shows in anthropics/knowledge-work-plugins.